**Our cost tracker logs one model per call. Is that still accurate after a fallback?**

*I handle spend reporting, and the engineers just enabled Claude API server-side fallback (beta).*

Not always. Server-side fallback retries a request on another model after a safety classifier refuses it, so a single request can contain several attempts on different models. The response reports how each attempt is billed, and your tracker should record costs per attempt.

A list in the `fallbacks` field holds 1–3 entries, and each entry gets one attempt. With `"default"` routing, which requires the `server-side-fallback-2026-07-01` beta, at most one fallback model runs. Prompt caches belong to one model, so the fallback model doesn't read the first model's cache. For estimates, token counting doesn't accept `fallbacks`, so count with each model's ID.